`co.rerank` is the Cohere Python client call that performs the second retrieval stage in the Claude Cookbook guide "Enhancing RAG with contextual retrieval" (September 13, 2024). It receives ten times as many candidates as needed from the contextual vector database `db`, scores them with `rerank-english-v3.0`, and returns the best `k` through `top_n`. A 0.1-second sleep follows each call for rate limiting.

```python
co = cohere.Client(os.getenv("COHERE_API_KEY"))
semantic_results = db.search(query, k=k * 10)
documents = [
    f"{res['metadata']['original_content']}\n\nContext: {res['metadata']['contextualized_content']}"
    for res in semantic_results
]
rerank_response = co.rerank(
    model="rerank-english-v3.0", query=query, documents=documents, top_n=k
)
time.sleep(0.1)
```